**Is there a secret effort level behind Claude's orchestration mode?**

*A coworker swears the exhaustive multiagent behavior comes from an unlisted effort tier unlocked by a beta header. True?*

No on both counts. An orchestration mode (a session switch that makes fan-out to parallel subagents the default) sends its Claude API requests at an ordinary documented effort value, and nothing hidden sits above the documented levels. Anthropic's Python example defines its model and effort like this:

```python
MODEL = "claude-opus-5-6"
EFFORT = "xhigh"
```

That effort value is set at the top level of every request, and doing it that way requires no beta header. The rest of the mode comes from two other pieces: a mid-conversation system message announcing it, on models and platforms that support those messages, and standing consent in the orchestration tool's description.